**What should my script log as evidence of which encryption key ended up on a Claude Platform workspace?**

Log `workspace.external_key_id` from the response to the attach call. In the Python SDK, a customer-managed encryption key (CMEK) is attached through the Admin API by updating the workspace, whose ID begins with `wrkspc_`:

```python
import anthropic

client = anthropic.Anthropic()

workspace = client.organization.workspaces.update(
    "<workspace-id>", external_key_id="ekey_<id>"
)

print(f"id: {workspace.id}")
print(f"external_key_id: {workspace.external_key_id}")
```

The second printed line shows the ID of the attached key. Allow for the request being refused, since that can happen. Check both IDs before you run it, too: attaching can't be undone, and Anthropic can't recover the protected data if the key is deleted.